SEP-985 (Model Context Protocol, created 2025-07-16) began its discovery flow with an unauthenticated attempt: the client sends the MCP request without a token. On an HTTP 401 Unauthorized reply, the client checks for a WWW-Authenticate header. When that header includes the `resource_metadata` parameter, the client extracts the URL and sends a GET to it, receiving the OAuth 2.0 protected resource metadata. SEP-985 has Final status and records the design as accepted, so the current MCP specification is authoritative for requirements.